**`compactBeforeNextTurn()` when no summary is returned (Anthropic TypeScript SDK)**

`runner.compactBeforeNextTurn()` normally leads the beta tool runner to request a summary and replace its message history with the API's compaction response, using the `compact-2026-09-04` beta. The replacement depends on a summary actually coming back. When the API returns none, the runner logs a warning and leaves the history exactly as it was.